The `status` field of a dream in Claude Managed Agents reports its lifecycle stage. A dream is a research-preview job that reorganizes a memory store using past sessions, and its status takes five values:

- `pending`: the dream was created successfully and is queued.
- `running`: the pipeline is processing, and `usage` updates as work progresses.
- `completed`: the run finished successfully, and `outputs` holds the new memory store.
- `failed`: the run ended with an error.
- `canceled`: the run was canceled.

The last three values are terminal states.